**Q: Last I knew, you proposed Model Context Protocol changes by writing them up in a GitHub Issue. Is that still where the proposal goes?**

A: That was the previous process, and SEP-1850 (an MCP process proposal created 2025-11-20) replaced it. The authoritative text of a SEP, the project's term for a proposal, lives in a markdown file in the `seps/` directory of the specification repository and arrives through a pull request.

Issues still have a place. You may open one for early discussion if you like, but it's optional. Once your pull request exists, the issue should link to the relevant file. SEP-1850 has Final status and is preserved as a historical record, so it doesn't show process changes made afterward.